A used-boat marketplace trials a time-matters sentence and an elapsed-seconds clock on its Claude Opus 5.5 research agent and saves somewhat less time than Anthropic reported on DRACO, a deep-research benchmark. Before hunting for a bug, the developer should know about one caveat in those runs.

Anthropic passed each agent's tool use through an internal safety check that customer requests on the Claude API don't have. The check added time to each request in every configuration. On DRACO, the single agent without the sentence and clock made about twice as many requests, and the team about a third more. More requests meant more of that added time, so the check probably makes the DRACO time savings look slightly larger.

The reported 47% saving for the single agent's typical task is therefore best read as slightly generous, and the marketplace's own tools also run at their own speed.